An administrator at a publishing house adds up each Slack channel's Claude spending and finds the sum falls short of what has counted against the company's monthly cap.

One possible source is private messages from staff who never connected a Claude account. Claude Tag, which is Claude working in Slack on Team and Enterprise plans, lets such workspace members (Slack guests excepted) DM it one-to-one on the organization's balance for a limited time. That usage counts toward the organization-wide limit but doesn't show in the per-channel breakdown.

Any of three changes stops these DMs: turning off **Allow direct messages**, limiting **Who can tag Claude** to the organization, or switching Claude Tag off for the workspace. Each reaches further than these DMs alone. The first also ends other one-to-one and group DMs, and the second governs who can use Claude Tag at all.